Broken layouts on differently sized screens tend to be discovered late, either in the final rounds of testing or after the site is in production. That claim comes from "Build responsive web layouts", an Anthropic article dated October 10, 2025, which also describes how most developers work: base styles first, then media queries for common breakpoints, manual checks on several devices, repairs, and another pass. In the article's assessment this iterative method does deliver results, but it takes a significant amount of time and leaves some edge cases uncaught.